Ninety days is the validity of the certificate that Anthropic's tunnel proxy uses for the inner TLS handshake in the Docker quickstart. It is RSA 2048, signed by a CA the user controls, and its CN is the tunnel domain. Three extensions are set: a `subjectAltName` listing both the tunnel domain and `*.<tunnel-domain>`, `authorityKeyIdentifier = keyid,issuer`, and `extendedKeyUsage = serverAuth`. This is the server certificate generated by the mcp-tunnels plugin's `/create-docker-mcp-tunnel` command.